The `proxy` key, nested in the `fetchOptions` client option, takes a proxy URL as a string when the Anthropic TypeScript SDK runs on Bun. It is specific to that runtime. Node.js uses a `dispatcher` built from `undici` 7 instead, and Deno uses a `client` built with `Deno.createHttpClient`.

```typescript
const client = new Anthropic({
  fetchOptions: {
    proxy: "http://localhost:8888"
  }
});
```